Two engineers at a farm-equipment rental platform are choosing between TypeScript and Go for the process that executes their agent's commands, and they want a checklist for the base image. Their target system keeps bash in a nonstandard directory that is listed on `PATH`.

For self-hosted Claude Managed Agents workers, where tools run in your own container, that location is a problem in every language: the SDK helpers require `/bin/bash` at exactly that path and do not look it up through `PATH`. The image must provide it there. Beyond that, the languages differ. The TypeScript SDK needs Node.js 22+ and needs both `unzip` and `tar` on `PATH`. Python and Go extract archives with their standard libraries, so those two utilities are not required for them. Sessions that use memory stores add a further requirement, a POSIX host with a writable `/mnt/memory`.